After adding a new extension to Claude Code, a technical writer always restarts his session because he can't tell whether the extension is live yet. The restart is often unnecessary, because Claude Code can apply some plugin changes on its own. When he installs a plugin from the `/plugin` interface, Claude Code can activate it during the install, and the install summary says whether it did, so reading that summary answers his question. For a plugin that has a `command` source, Claude Code can also reload the plugin itself. Other changes made in the `/plugin` menu go through `/reload-plugins`, which runs when the menu closes. Any cost to the prompt cache, the stored copy of the conversation that requests reuse, comes on the first turn after the change applies.